**Q: What's the order of messages for MCP progress? Is a last "100%" notification allowed after the result goes out?**

In Model Context Protocol (MCP) version 2026-07-28 the sequence has three steps. First, the client sends a method request that includes a `progressToken`. Next, while the operation runs, the server sends `notifications/progress` messages, for instance 0.2, 0.6 and 1.0 out of 1.0. Finally, once the operation is complete, the server sends the method response.

A trailing update after the result is not allowed, because progress notifications MUST stop after completion. If you want to report a final value such as 1.0 of 1.0, send it before the response. The middle step is optional, so a server may skip it entirely.